To mark one flagged message as fine inside a case that is a violation overall, a team needs judgments at the message level as well as the case level. The entry for that message identifies it, states `no_violation`, and must carry `null` as its category. Entries that report a violation take either a category or `null`. These entries form the optional `verdicts` list in the respond request of Anthropic's beta Safety Cases API, while the top-level `determination` still covers the whole Safety Case. Note the singular field name, unlike the case-level `policy_categories`:

```json
{
  "item_id": "msg_01XFDUDYJgAACzvnptvVoYEL",
  "determination": "no_violation",
  "policy_category": null
}
```